**Documentation skill (Cloudinary plugin for Claude)**

The documentation skill is included in the Cloudinary plugin for Claude, and its job is to fetch live Cloudinary docs. According to the plugin's listing on claude.com, this is done "so responses are always accurate and backed by official references." A sample request from that listing that asks for documentation is "Show me the Cloudinary docs for video transcoding options".